The head of R&D at an energy company wants two things for a planning review: what the science features in Claude are costing, and how the number of people using them compares with the company's other Claude products. Her assistant has found adoption and session metrics but no costs.

Both answers come from the Overview tab of Analytics. After opening Analytics from the user menu, the assistant goes to Overview and selects Claude Science in the product filter. That is the route for seeing Claude Science spend and for comparing active members across products. The separate Claude Science tab shows adoption and session metrics instead. The spend figure leaves out replies that don't use the Claude Science plugin, plugin use before December 18, 2026, and plugin use in organizations with restrictions such as HIPAA or customer-managed encryption keys.